Callers to a restaurant's phone reservation line, powered by the Claude API, hear an awkward silence after asking for a table. The developer's timer shows a quick response, but it stops as soon as Claude issues a tool call to check availability. For a voice turn, or a chat that streams, the wait that usually matters is time to first visible output, abbreviated TTFT in the `/claude-api latency-optimize` workflow.

TTFT generally measures how long until the first text or tool call appears, after any thinking. Voice narrows that definition to the first text, because a tool call isn't speech and the caller hears nothing from it. The workflow assumes this wait by default for voice applications and states the assumption. The developer should therefore stop the timer at the first text, past the availability lookup if that comes first.